Home inspectors dictate notes, and a reporting tool turns them into long write-ups with Claude. When a write-up pauses halfway through the section on the roof, the tool's author reasons that Claude needs to see the half-written paragraph, so she plans to append it to the conversation history before continuing.

With Resumable Messages, a Claude API beta (header `resumption-2026-10-08`), that step must be left out. The half-written block arrives in the response field `incomplete_content`, and items from that field must not be sent back in `messages`. The field exists for information only.

She can log it while debugging, or ignore it entirely when the tool resumes the turn. What tells the tool that it can resume is `stop_details.resumption` with the type `available`, which also carries the `token`.